`max_workflow_runs_error` is the `error.type` value that Claude Managed Agents (beta) uses when it refuses to start a dynamic workflow run because the limit of open runs has been reached. That limit is 10 by default. The value appears on the `workflow_run.error` event and nowhere else, and `workflow_run_id` on that event is `null`, since no run was created.